**Quiz me on Claude prompt caching. Entry written at block 15, next request has 35 blocks, and I mark only the last. I say that's a hit, since 35 minus 20 is 15.**

It's a miss, by one position. The lookback window is 20 positions and the `cache_control` breakpoint counts as the first of them. Starting from block 35, the system checks blocks 35 through 16 and finds no entry. Block 15 would be the twenty-first position, so the entry there is never examined and the request gets no cache hit. To recover it, add a second breakpoint at block 15. Each breakpoint opens its own lookback window, and the one beginning at block 15 finds the entry that the earlier request wrote.